Halfway through a repair, `helm install` fails for a travel-booking agent on self-hosted Claude Managed Agents. The engineer was reinstalling the sandbox chart because GKE had removed Agent Sandbox `v1alpha1` before the switch to `v1beta1`. Her habit after a failed install is to wipe the release and start clean.

Here, `helm uninstall` does damage: it deletes the network policies of the sandboxes. She should leave it alone, correct whatever caused the failure, and run all of the reinstall commands again. If the only conflict is on `.spec.replicas`, she adds `--force-conflicts` to the install:

```bash
kubectl -n cma delete sandboxtemplates,sandboxwarmpools --all
kubectl -n cma delete secret -l owner=helm,name=cma
helm install cma kubernetes/chart --namespace cma -f cma-values.yaml --wait --force-conflicts
kubectl -n cma rollout restart deployment
```

These run from the top directory of the server's release archive, with her environment's names and values.